Giving an AI model access to tools and data that live on the internet is the job of a remote MCP server. Such a server is hosted by its developer and exchanges messages with AI apps like Claude across the internet, in contrast to earlier MCP servers, which were confined to running locally on a machine such as a laptop. The letters stand for Model Context Protocol, the open standard Anthropic created for connecting AI applications to tools and data.